# Review checklist: verifying a legacy memory import into Claude

Use this checklist after importing memory from another AI provider into Claude on the web or Claude Desktop. It is written for the legacy memory experience that a small number of Team and Enterprise organizations still have, identified by **Memory** in **Settings > Capabilities** or a **Generate memory from chat history** setting. A review is worthwhile because imports are experimental, still in active development, and not always incorporated successfully.

- [ ] **The export came out in the requested form.** Anthropic's recommended prompt aims to gather all your context in one chat. It asks the other service for every stored memory and learned context in one code block, with entries written as `[date saved, if available] - memory content`, your wording kept verbatim where possible, and nothing summarized, grouped, or omitted.
- [ ] **The old service confirmed completeness.** The prompt ends by asking whether the list is the full set or whether entries remain. Read that answer.
- [ ] **The edits match the export.** Claude extracts key information from the pasted text and stores it as individual memory edits. "Manage edits" lists them for review.
- [ ] **The memory reads correctly from Claude's side.** Select "Manage" next to **Your memory** in **Settings > Your Claude** to see it exactly as Claude does. The older Settings layout uses "View and manage memory" in **Settings > Capabilities**.
- [ ] **A copy exists on your computer.** In a chat, send "Write out your memories of me verbatim, exactly as they appear in your memory." Paste the response into a local file, which can act as a backup or travel with you to another AI service.